Building a FHIR-compliant REST API and implementing clinical data validation both call for patterns specific to HL7 FHIR R4, the healthcare data exchange standard. Claude Code gets RESTful API patterns and validation implementation patterns for that standard through an agent skill. A developer looking for it should install the FHIR Developer agent skill in Claude Code.